`gh`, `gcloud`, and `terraform` are examples of programs that can fail TLS verification on macOS when Claude Code runs them with Bash sandboxing on. By default, the sandbox blocks the macOS service that verifies TLS certificates. Add a pattern such as `gh *` to `sandbox.excludedCommands` so the program runs unsandboxed, keeping patterns narrow because excluded commands get your own access to files and hosts. If you use a custom TLS proxy and certificate authority, look at `sandbox.enableWeakerNetworkIsolation`, but be aware that it can let data leave through that macOS service.